A team building an internal assistant for a logistics company wants Claude both to change deployment scripts and to run shell commands. Their first plan splits the work into two separate services, because they assume file editing must stand alone in a request.

On Claude Platform, that split is unnecessary. The text editor tool, which lets Claude view, create and edit files, can be used alongside other Claude tools, such as the Bash tool for running shell commands. Two checks apply when combining tools.

First, match each tool version to the model in use. Text editor versions are dated identifiers such as `text_editor_20250728`. Second, account for the additional token usage of every tool included in the request. The `text_editor_20250728` tool alone adds 974 input tokens on Claude 4.7 and later models and Claude Mythos Preview, or 745 on Claude 4.6 and earlier models.